The deploy job for a concert-hall seating assistant authenticates with a service account key that is scoped to the whole organization rather than to one workspace. Its Terraform run can't manage the assistant's Claude Managed Agents resources.

By default, the Anthropic Terraform provider on the Claude API treats an organization-scoped personal key or service account key as an organization-level credential, and such a key can't manage Managed Agents resources. That limit doesn't apply once the provider block names a workspace:

```hcl
provider "anthropic" {
  organization_id = "00000000-0000-0000-0000-000000000000"
  workspace_id    = "wrkspc_00000000000000000000000"
}
```

The key then acts in that workspace. If it can't use the workspace, the provider stops with an error.

Other limits remain. An organization-scoped key can't manage service accounts, workspace service accounts or federation resources, which need a federation rule with `org:admin` or a login with `--scope org:admin`.